The App Attest token that Anthropic issues to an iOS or macOS device is scoped to the developer's workspace and permits two operations on the Claude API: sending messages and counting tokens. It carries no end-user identity, since App Attest verifies which app is calling and not who is using it. Any logic that depends on the individual user has to be handled in the app.